**Q: Update Bundle Plugins for Claude Tag: does it append or replace? Can I include other Bundle fields in the same call?**

It replaces, and you can't include other fields. In the Claude Tag API (beta, Claude Enterprise only), this request body accepts only `plugin_ids`, and any other field returns `400`. The result depends on the value in the JSON body:

| Value of `plugin_ids` | Result |
| --- | --- |
| A list of IDs | Replaces the list, ignoring repeats |
| An empty list or `null` | Clears the list |
| Left out | Changes nothing |

`null` and an omitted field do different things: the first empties the Bundle's plugin list, and the second leaves it alone. A Bundle's `instructions` go to the Update Bundle request instead.